**`Stop` hook (Claude Code)**

A `Stop` hook runs your script whenever Claude tries to end its turn in Claude Code. If the script exits with code 2, Claude is sent back to work. Claude Code itself, the harness, enforces this instead of leaving it to the model. There are exceptions, such as the block limit and structured output that matches your schema. This hook in `.claude/settings.json` blocks the stop when the typecheck fails:

```json
{
  "hooks": {
    "Stop": [
      {
        "hooks": [
          { "type": "command", "command": "pnpm tsc --noEmit 1>&2 || exit 2" }
        ]
      }
    ]
  }
}
```